Rodrigue Schäfer, Vice President of Platform at Delivery Hero, held that the constraint shifts downstream as agentic engineering, the use of AI agents to do software work, accelerates the development phase. He expressed the point as arithmetic: "If you churn out five times more changes to your production environment, you will have five times more incidents if the change failure rate remains at the same level." His remark appears in the Claude customer story on Delivery Hero.